**Q: Just checking: among Anthropic's pre-built finance agents, NAV calculations belong to the General ledger reconciler?**

Correct. General ledger reconciler has two jobs: it reconciles general ledger accounts, and it runs net asset value (NAV) calculations against the books of record. Anthropic places it in the finance and operations group of its ten pre-built finance agent reference architectures, alongside KYC screener, Month-end closer, Statement auditor, and Valuation reviewer. Each reference architecture is a template that packages the skills, tools, and data connections for one workflow. Firms can customize General ledger reconciler to their own data sources, review steps, and modeling standards.